Changing the key on an existing C# cloud platform client through `WithOptions` has no effect in the package releases that depend on Anthropic C# SDK v13: an `ApiKey` or `AuthToken` supplied that way is ignored. The Bedrock, Bedrock Mantle, Foundry, Google Cloud and AWS clients, along with `AnthropicVertexClient`, keep the credentials they were constructed with. For AWS, the way to call Claude with another key is to put it in the `ApiKey` property of `AwsClientOptions` and construct a fresh `AnthropicAwsClient`.